An admin who opens the MCP tunnels page in the Claude Console to archive a tunnel has to check the sidebar first. The workspace picker there must be set to the workspace that owns the tunnel, and only then does the admin go to the tunnel's row menu and select **Archive**. The reason is workspace scoping, since every MCP tunnel on Claude Platform belongs to a workspace. These tunnels, which reach MCP servers running in a private network, are in research preview.